`content` is the field of a `user.custom_tool_result` event that carries a custom tool's output into a Claude Managed Agents session. It holds an array of content blocks, so text output is written as `{ type: "text", text: "..." }` inside brackets and not as a bare string. It sits beside `custom_tool_use_id`, which identifies the call being answered. In the TypeScript SDK's beta namespace:

```typescript
await client.beta.sessions.events.send(session.id, {
  events: [
    {
      type: "user.custom_tool_result",
      custom_tool_use_id: "sevt_abc123",
      content: [{ type: "text", text: "All 42 tests passed." }],
    },
  ],
});
```